The 20-block lookback window, the span of positions that Claude prompt caching checks per breakpoint for an earlier cache entry, is the same whichever way caching is enabled. So are pricing, minimum token thresholds and context ordering requirements. Automatic caching (a top-level `cache_control` field in the Messages API) and explicit breakpoints (`cache_control` on content blocks) share one underlying caching infrastructure, so moving from explicit to automatic alters none of these rules.